`shared.subject`, `shared.standard_code` and `shared.standard_text` are fields of `lesson.json`, the file into which the `k12-lesson-plan-creation` skill (in Anthropic's anthropics/k12-teacher-skills repository) maps lesson content. For a science lesson, the first is set to `"Science"`. The other two carry the Performance Expectation verbatim, meaning the standard's code and wording are copied without change.

```
shared.subject: "Science"
shared.standard_code / shared.standard_text: the Performance Expectation, verbatim
```